**Which compliance activity records an organization-wide change**

Completed setup of a managed organization on AWS Marketplace is logged by the Claude Compliance API as `managed_organization_setup_completed`. A member requesting Anthropic's review of an organization ban yields `org_ban_appeal_submitted`, and starting bulk deletion yields `org_bulk_delete_initiated`. Turning the analytics_api capability on or off is `org_analytics_api_capability_updated`; switching how invoices are collected is `invoice_collection_method_updated`. When a role, a workspace or a Verification Portal linked cloud account gains or loses a capability grant, `GET /v1/compliance/activities` shows `org_capability_grant_added` or `org_capability_grant_removed`.